**Claude Desktop and PDFs over 20 MB**

Claude Desktop, including its chats, handled large but short PDFs better after Claude Code 2.1.359, released January 5, 2027. The improvement covered PDFs over 20 MB that have up to 10 pages, and it applied when Claude Desktop is used with an organization's own model provider or server. For those files, Claude began to see the pages at the first read and to receive the text as well.